NDA triage in Claude Cowork should measure each agreement against your team's positions on term, law and carve-outs, not against a generic checklist. Claude gets those positions from two files, the NDA playbook and the standard mutual template, kept together on your machine in a folder such as NDAs / Intake. The triage card that Claude produces is saved to the same place it reads from. You designate this location, known as the working folder, with **+ Add folder** in the Claude desktop app.